An OEE (overall equipment effectiveness) availability figure may point to a maintenance problem, or it may be only a definitional artifact. According to `time-config.md` in the Claude for Manufacturing plugin, the difference lies in how the denominator is defined. A plant takes its scheduled shift hours and subtracts what it chooses to exclude, for example breaks, scheduled changeovers or planned maintenance windows. The result, which the onboarding interview asks each site to define, is planned production time.